**Decision Guide: What to Study After "Introduction to Claude Cowork"**

The Claude Academy course "Introduction to Claude Cowork" points learners to four resources for going deeper. They answer different needs, so the choice depends on the gap you want to close.

| Your situation | Resource | What it covers |
|---|---|---|
| You want the basics of working well with AI | AI Fluency: Framework & Foundations | Prompting, evaluating output, and knowing when AI is and isn't the right tool |
| You want a fuller picture of what the technology can do | AI Capabilities and Limitations | A deeper survey of what generative AI tools can do across modalities and surfaces |
| You want to use Claude beyond Cowork | Claude 101 | Using Claude across all surfaces |
| You need ideas for the next task to hand over | Claude use-case library | Ideas and inspiration, once filtered to Claude Cowork |

The first two are easy to confuse because both concern AI in general. "AI Fluency: Framework & Foundations" is about the user's own practice, such as how to prompt and how to judge what comes back. "AI Capabilities and Limitations" is about the tools and surveys what generative AI can do.

"Claude 101" has a particular relationship to the Cowork course, since it is the companion course. Its subject is Claude on every surface, a surface being a place where a person works with Claude.

If your question is simply what to delegate next, go to the Claude use-case library and apply the Claude Cowork filter to see relevant ideas.